**Does an MCP connection differ between browser, script and terminal?**

A developer who connects to a Model Context Protocol (MCP) server in the MCP Inspector's browser interface and later switches to its scriptable command line or its terminal UI gets identical connection behavior. Transports do not change, configuration files are common to all three, OAuth state on disk is shared, and the negotiation between the legacy protocol era and the modern 2026-07-28 era works alike. The reason is that the Web, CLI and TUI clients are all built on one shared core.